# Timeline: How Carvana Arrived at Claude Tag

Carvana, the online car retailer, reached Claude Tag, an Anthropic-hosted AI that works in Slack channels, after building two bots of its own. Anthropic's customer case study gives the order of events mostly without calendar dates.

**Background, since Sonnet 3.5.** An internal testing group called the Pathfinders had been trying Claude models on coding and other complex, multi-step work.

**First bot.** Carvana wanted AI inside Slack, where entire teams could watch it work and jump in. Its first attempt was a homegrown agent loop: an API call wired to a few tools, sometimes looping back for a second pass.

**Second bot, about a year before the case study.** The company wrapped the Claude Agent SDK in a Slack app. Both versions shipped and both did the job.

**The maintenance period.** A small team had to babysit the bots on top of its real work. Alex Devkar, SVP of Engineering and Analytics, said the internal tools "demonstrated what was possible," but that maintaining them "required time and resources that could be better spent running the business." The wholesale platform team chose not to adopt them, unsure how long they would be supported or whether another migration would soon follow.

**Claude Tag launches.** Carvana adopted it and replaced both bots. The wholesale platform team came to rely on it in production.

**At the time of the case study.** Claude Tag defaulted to Opus 5, which Carvana found very well-suited to the range of tasks run through Tag, and teams across the company used Opus, Sonnet, and Haiku according to each workflow's needs. The reported results were 56% fewer alerts in the retail science channel and answers 65% faster for the wholesale platform team's issue and alert triage.